**Q: Streaming, guided generation, tool calling: which of these do I lose if my `LanguageModelSession` runs on Claude?**

None of them. Claude for Foundation Models, the beta Swift package for the OS 27 betas, makes Claude conform to `LanguageModel`, the protocol in Apple's Foundation Models framework. Because of that conformance, Claude sits behind the same `LanguageModelSession` API that drives Apple's on-device model. Calls to `respond(to:)`, streamed output, guided generation, and tool calling behave the same way with either model. What differs is the value handed to the session:

```swift
let model = ClaudeLanguageModel(name: .sonnet5, auth: auth)
let session = LanguageModelSession(model: model)
let response = try await session.respond(to: "Suggest a name for a hiking app.")
```

Here `auth` is the credential you configured. The package's APIs might change during the beta.